Suppose a team already knows Claude's OAuth endpoints, client authentication, token requests, lifetimes and redirect URI rules from building Linked billing. That knowledge carries over when the team adds sign-in, but the differences need checking. For instance, sign-in has its own scopes and leaves out `connection_type`. In any such conflict, the rules specific to signing in with Claude, a beta feature, take precedence for sign-in requests.